To disconnect Claude from their Indian Railways trips and watches, a user goes to railcore.tech and opens Account, then Sign-in and security, then Connected apps; this can be done at any time. The account managed there is the one that holds the user's preferences, train watches and saved trips. It is a RailCore account, needed to sign in to the RailCore connector for Claude, and it can be set up during the sign-in step itself.